A freelance backend developer has set aside an afternoon for an agent-building class and does not want to lose the opening minutes to setup. She asks what should already be on her laptop when she presses play.

The class is Anthropic's on-demand workshop "How to ship and scale agents with Claude Managed Agents". Because participants build an incident-investigator agent live on their own laptop, Anthropic lists three preparation steps. First, she clones the workshop repository at cwc26.short.gy/workshops. Second, she enters this session's repo by running:

```
cd cwc-workshops/ship-your-first-managed-agent
```

Third, she has her Anthropic API key ready. With the repository cloned, the terminal in `ship-your-first-managed-agent` and the key at hand, she has met the workshop's listed prerequisites and can follow the build.